"A field guide to Claude Fable 5" (claude.com, July 6, 2026) groups its author's patterns for uncovering unknowns into three phases. Unknowns are the gaps between what Claude is given and the actual constraints of the work. Pre-implementation has five patterns: blind spot pass, brainstorms and prototypes, interviews, references, and the implementation plan. During implementation there is one, implementation notes. Post-implementation has two: pitches and explainers, and quizzes. The author introduces them as some of the patterns they use.